On a Kubernetes cluster running a game studio's bug-triage tools, an engineer has just finished repointing a Claude Enterprise MCP tunnel that was installed with the wrong ID. An Owner already cancelled the token used to rerun setup. Listing the cluster's Secrets, the engineer still sees one named `tunnel-setup` and isn't sure it should stay.

For a Helm install, the first cleanup step after correcting a tunnel domain or ID has two halves. In claude.ai, an Owner revokes each setup token obtained for the correct tunnel, under **Setup tokens** on the tunnel's page. In the cluster, any `tunnel-setup` Secret gets deleted. The studio has done only the first half, so the engineer now deletes that Secret.

The names need care: `tunnel-setup` goes, while the Secret named `mcp-tunnel` is kept. Installs made with Argo CD or `kubectl apply` follow the Helm instructions wherever their tool has none of its own.